**Reading the conversation between client and server**

Aisha is debugging a library-catalog MCP server with print statements around every handler. She copies request IDs into a text file to work out which response belongs to which call, and she loses track whenever notifications arrive in between.

The Protocol tab of the MCP Inspector web client does that matching for her. It shows the JSON-RPC transcript, with requests paired with their responses and notifications inline. MRTR rounds are grouped as one conversation, and spec errors are rendered by class. Expanding an entry shows the full JSON-RPC exchange, and entries can be cleared or exported.

Aisha launches `npx @modelcontextprotocol/inspector node build/index.js`, opens the printed URL, calls a tool, and switches to **Protocol**. The Network tab covers the HTTP layer instead, and the Console tab covers a stdio server's `stderr`.